**Q: Besides our Enterprise Admin Console org, we have an older claude.ai org that pushes server-managed settings. Anything to do before the next update round on machines using `allowedAdminConsoleOrgUUIDs`?**

Yes, add that organization's ID to the list first. Claude Code 2.1.337 and standard Claude Desktop 19.9903.0 limit the server-managed settings of organizations that aren't named in `allowedAdminConsoleOrgUUIDs`, so once developers reach either version, your claude.ai organization's settings would be limited unless it's listed. The same goes for a Claude Console organization with server-managed settings. The setting is an array, so both IDs fit:

```json
{
  "allowedAdminConsoleOrgUUIDs": ["your-id", "other-id"]
}
```

Deploy the updated managed settings before developers move to either version.